**The layout of a raw video frame in the Zoom Windows Meeting SDK**

The Zoom Windows Meeting SDK delivers raw meeting video in YUV420, also called I420. This format splits an image into three separate blocks of bytes, known as planes. The Y plane holds luma, which is brightness, at full resolution. The U plane (Cb) holds blue-difference color, and the V plane (Cr) holds red-difference color. Both color planes are stored at quarter resolution, with half the width and half the height of the image.

The size of each plane follows directly from the frame's dimensions. The raw video capture guide in the Zoom plugin for Claude, kept in the `anthropics/knowledge-work-plugins` repository, gives the Y plane as `width * height` bytes. U and V are each `(width / 2) * (height / 2)` bytes, which equals `width * height / 4`. Added together, a frame takes `width * height * 1.5` bytes, arranged in the order Y, then U, then V.

A 1920x1080 frame shows the arithmetic with real numbers:

| Plane | Dimensions | Bytes |
|---|---|---|
| Y | 1920 * 1080 | 2,073,600 |
| U | 960 * 540 | 518,400 |
| V | 960 * 540 | 518,400 |
| Whole frame | 1920 * 1080 * 1.5 | 3,110,400 |

In code, each frame arrives as a `YUVRawDataI420*` object. Two methods report its dimensions, and three more return pointers to the planes:

```cpp
int width = data->GetStreamWidth();    // e.g., 1920
int height = data->GetStreamHeight();  // e.g., 1080

const char* yBuffer = data->GetYBuffer();  // Brightness
const char* uBuffer = data->GetUBuffer();  // Blue-difference
const char* vBuffer = data->GetVBuffer();  // Red-difference

size_t ySize = width * height;
size_t uvSize = (width / 2) * (height / 2);
```